**Q: Why do I only get 20 user profiles back from the Claude API? Can I ask for 500 at once?**

Twenty is the default page size, and 500 is over the cap. The beta List User Profiles endpoint, `GET /v1/user_profiles`, has an optional `limit` query parameter that sets the maximum number of profiles to return. It accepts values from 1 to 100 and defaults to 20.

```bash
curl "https://api.anthropic.com/v1/user_profiles?limit=100" \
    -H 'anthropic-version: 2026-10-21' \
    -H "Authorization: Bearer $ANTHROPIC_API_KEY"
```

To collect more than 100, pass the response's `next_page` cursor as `page` in further requests. `limit` is a maximum: with the `enforcement_status[]` filter set, a page may hold fewer profiles even when more remain.